# How to make the first Admin API write of a Claude Desktop configuration

These steps apply when your organization has not yet saved a configuration in Claude Desktop's Enterprise Admin Console and you want to create it through the Admin API.

1. **Create a key with both scopes.** As the Primary Owner, in the Claude Desktop deployment's organization, select `read:desktop_config` for reading and `write:desktop_config` for replacing. Scopes are the permissions attached to a key.

2. **Try a read and expect `404`.** A read of `https://api.anthropic.com/v1/organizations/desktop_config` returns `404` for as long as no configuration has been saved. The same code also covers a missing or malformed key and a key from another organization, so rule those out.

3. **Write `update.json`.** Include `config`, `status`, and `group_settings`, and set `expected_version` to `0`. Give actual header values, since none are stored yet. Keep credentials out of `config.inference.baseUrl`; the server rejects a URL that embeds them with `400` and saves nothing.

4. **Post it.**

```bash
curl -sS --fail-with-body -X POST https://api.anthropic.com/v1/organizations/desktop_config \
  -H "x-api-key: $ANTHROPIC_ADMIN_KEY" \
  -H "anthropic-version: 2023-06-01" \
  -H "content-type: application/json" \
  -d @update.json
```

5. **Read any error text.** `--fail-with-body` (curl 7.76 or later) preserves it. A `400` message tells you which field failed and which rule it broke, as in `config.inference.baseUrl: must not embed credentials in the URL`. A `403` means either that the key lacks the needed scope or that it isn't an organization-level key. In the missing-scope case, compare the two things the message spells out: the scopes your key holds and the scope the request requires.

A successful write returns the stored document.